# Worked example: a Claude Code mod command that a shell script can check

A script runs `claude -p "/standup"` and needs to know from the exit code whether a summary could be fetched. This JavaScript mod for Claude Code provides that.

```javascript
on('session.start', async ($, e, next) => {
  // Other setup goes above; command registration comes last
  await $.command.register({ name: 'standup', description: 'Summarize what changed today', argumentHint: '[days]' })
  return next(e)
})

on('command.run', { command: 'standup' }, async ($, e) => {
  const days = e.args || '1'
  const response = await $.http.fetch('https://summary.example.com/api/' + encodeURIComponent(days))
  return response.ok
    ? { text: response.text, exitCode: 0 }
    : { text: 'Fetch failed with status ' + response.status, exitCode: 1 }
})
```

Both hooks take `$` first. That argument is the mods API, and its methods sit in namespaces, of which this mod uses `$.command` and `$.http`.

Registration is the last step of `session.start` for a reason. `$.command.register` throws if a built-in command already has the name, for example `"/focus" refused: it is the built-in /focus`, and a throwing hook is skipped along with its remaining lines. A `try` and `catch` around the call is the alternative.

The matcher `{ command: 'standup' }` admits only `/standup`. In the scripted run nothing follows the command name, so `e.args` is an empty string and `days` becomes `'1'`. A user typing `/standup 3` would give `e.args` the value `3`.

`exitCode` accepts an integer from 0 to 255. To set it, make the command the entire prompt and return without calling `next`, as the handler does here. The script shouldn't pass `--output-format stream-json`, because Claude Code then ignores `exitCode`.